**How the same sales figure can read as down 19% or up 8%**

Sales of USD 21,400 through July 27 look 19% lower when measured against all of June, but 8% higher when measured against June through the 27th, which brought in USD 19,800. The first comparison is meaningless because it pits an unfinished month against a complete one. The remedy is to mark the figure as month-to-date through a stated day and compare it with the prior month through that same day. This example comes from the gotchas file of the report-builder skill in Anthropic's Small Business plugin, which says owners have based staffing decisions on the false drop.